Linked billing, the beta Claude Console feature for paying Anthropic directly for Claude usage in a third-party app, works at the organization level. A single approval from an Admin or Billing member covers the whole organization. The link is owned by the organization and not by the approver, so it remains active if that person leaves. Each organization can hold one link per app.